Users sometimes want an answer that isn't among the choices in Claude's clarifying question. A Claude Agent SDK app can let them write one by adding a text-input entry below the options from `AskUserQuestion`, labeled "Other". What the user types becomes the value in `answers` for that question; returning the literal label "Other" is incorrect. In a TypeScript callback, where `q` is the question and `customText` holds the typed answer:

```typescript
answers[q.question] = customText;
```